If a Java program needs a task budget, context editing or the MCP connector from the Claude API, its request belongs on the beta endpoint. That means calling `client.beta().messages()` in the Anthropic Java SDK and building with types whose names begin with `Beta`. Context editing takes a `BetaContextManagementConfig`, and the connector takes a `BetaMcpToolset`. The budget sits one level down, as a `BetaTokenTaskBudget` handed to the `taskBudget` setter of a `BetaOutputConfig`.

```java
.outputConfig(BetaOutputConfig.builder().taskBudget(BetaTokenTaskBudget.builder()...))
```